A graduate student keeps running lists of reading ideas in her Fastmail account and would like Claude to start new lists, extend old ones and dig up something she jotted down months ago. The Fastmail MCP server in the Claude marketplace has five tools for notes: `create_note`, `read_note`, `add_to_note`, `search_notes` and `delete_note`. By their names, they make a note, read one, add to one, search among them and remove one. The server also offers two further tools, `list_identities` and `set_memo`. MCP is an open standard for how AI clients such as Claude talk to external data and tools, and Fastmail says that Claude, when pointed at its server, works against the user's real Fastmail account.